`jti` is the unique ID of a Claude Managed Agents workload authorization grant, a short-lived JWT identifying an agent (beta, by request). Your authorization server accepts a grant only if it hasn't already accepted one with the same `jti`. The current time must also fall between `nbf` (not before) and `exp` (expiry). If you additionally check `iat`, the signing time, allow a few seconds of clock skew.